`BetaToolRunner` and Managed Agents support carry the beta label in the Anthropic C# SDK for the Claude API. `BetaToolRunner` provides automatic tool execution loops and is imported from `Anthropic.Helpers.Beta`, a namespace that it shares with other beta helper utilities. Tool use itself is supported via the Messages API, and the runner is a beta helper offered on top of that support.

```csharp
using Anthropic.Helpers.Beta;  // BetaToolRunner (beta) and beta helper utilities
```